`disabledBuiltinTools` and `builtinToolPolicy` are the two Claude Desktop keys for which the Claude apps gateway keeps the base policy's restriction. The base is the `match: {}` catch-all policy in `gateway.yaml`. When its `desktop` block and a role policy's `desktop` block both set `disabledBuiltinTools`, the gateway uses the union of the two lists. When both set `builtinToolPolicy`, a tool given any value other than `allow` in the base retains that value, even if the role policy sets `allow` for it.